A landlord named Osei needs bids for a kitchen update. His plans are scattered across a materials spreadsheet, a set of inspiration photos, and a style guide, and forwarding all of it leaves each contractor to guess what he wants.

Claude can synthesize information from multiple formats, including spreadsheets, images, and style guides, into a single structured document. Osei asks Claude for a contractor brief and lists its contents: the style breakdown, the selected materials with specs and sources, budget allocation by category, must-haves versus flexible items, and key questions about each contractor's experience with those specific materials. He adds that it should be something he can send out to get accurate bids.